A developer building practice labs for a capture-the-flag training site hears about Claude Mythos 5.1 and looks for a premium tier to buy, expecting a larger context window at a higher price.

Both expectations miss. Access to Claude Mythos 5.1 depends on verification: the model is available only to organizations verified through Anthropic's verification programs. To request it, the organization applies to whichever program covers its use case. The Cyber Verification Program is one example of such a program.

What a verified organization receives is the same model as Claude Fable 5.1, with identical specifications and pricing. That means a 1M-token context window, 128K max output tokens, $10 per million input tokens and $50 per million output tokens. On the Claude API, the model ID is `claude-mythos-5-1`. For the training site, the next step is choosing the right program and submitting an application.